An application built on the Claude Agent SDK in TypeScript does not receive `<script>` or `<style>` tags in the preview HTML for a clarifying question, because the SDK removes them before the app's callback sees the content. What arrives is a styled `<div>` fragment that Claude wrote for the option. That fragment is stored in the option's `preview` field, which the `AskUserQuestion` tool provides under this setting:

```ts
toolConfig: { askUserQuestion: { previewFormat: "html" } }
```